**Which Claude API tools have a schema from Anthropic but run on my side? List, please.**

There are five, known as Anthropic-schema tools:

- `memory`: managing scratchpad memory
- `bash`: running shell commands
- `text_editor`: editing files
- `computer`: controlling a desktop
- `browser`: controlling a browser

Anthropic publishes the tool schema for each one, and your application handles execution. The execution model is identical to that of tools you define yourself. The response contains a `tool_use` block, your code runs the operation, and you send back a `tool_result`. If Claude calls `browser`, for example, nothing happens in any browser until your application performs the action and reports the outcome.